On a market-research tool, long competitor reports sometimes stop midway. The developer's workaround throws the partial response away and sends the original question again, which starts the whole job over.

The Claude API can pick the work up instead. The tool relies on web search, a server-side tool, and these partial responses have `stop_reason: "pause_turn"`, meaning the API's server-side sampling loop reached its iteration limit. To continue, append the response to `messages` as a new assistant message, unchanged, and make another request. The server resumes where it left off. In the Python SDK:

```python
messages.append({"role": "assistant", "content": response.content})
response = client.messages.create(
    model="claude-opus-5-6", max_tokens=16000, messages=messages, tools=tools
)
```

Pass `response.content` whole, without trimming blocks or extracting only the text. The new response can pause as well, so check `stop_reason` again and cap the number of resumes.